With `org_security_control_attestation_updated`, the Activity Feed of Anthropic's Compliance API uses one activity type for five events affecting an organization's attestation of a security control on the Security posture page. The `action` field separates them. `attested` means that a person recorded an attestation, `changed` means a save with another value, `renewed` means a save with the same value, and `cleared` means that a person cleared it. The fifth value, `lapsed`, means that the attestation ended automatically.